**Linux paths in the picker and a slower first start**

Seeing a path like `/home/you/project` in the folder picker of Claude Code Desktop on Windows means that browsing is taking place inside a WSL 2 distribution. Until a project folder is chosen, the session's location is that distribution's home directory. A slightly longer wait is also normal the first time a distribution is used, while Claude performs its setup there. These behaviors all belong to a WSL session in the Code tab.